Python was the only language of the first Claude Platform tool for executing code. That limit ended on September 2, 2025, when a replacement appeared in beta that let Claude execute Bash commands, manipulate files directly, and write code in other languages. Anthropic released the replacement as v2 of the code execution tool, superseding the Python-only original.